Archive Tunnel Certificate in the Claude API's Tunnels API has two path parameters, and both are strings. `tunnel_id` identifies the tunnel and has the form `tnl_...`. `certificate_id` identifies the certificate to archive and has the form `tcrt_...`. They fill the placeholders in this path:

```
POST /v1/tunnels/{tunnel_id}/certificates/{certificate_id}/archive
```

The Tunnels API is a research preview and requires `anthropic-beta: mcp-tunnels-2026-06-22`.